The bike-shop chain's repair assistant keeps telling mechanics to use a supplier that closed last spring, because it saved that name in its notes months ago. The operations lead has tried starting a chat and asking the agent to forget it. She would also like to bring in an existing parts guide and take a copy of everything the agent has learned.

With memory stores, a beta feature of Claude Managed Agents, none of this has to go through the agent. A memory store holds text documents called memories, and each memory is addressed by a path, such as `/suppliers.md`. Any memory can be read and edited directly through the API or the Claude Console.

She can correct the supplier note in the Console (tuning), load the parts guide as new memories (importing), and read the memories out through the API (exporting).